**When a terminal connection doesn't record the SSH host key**

A user follows the common fix for a host key failure in Claude Desktop, connects from a terminal, and the key still isn't stored. In that case the host can be given a certificate issued by the organization's host certificate authority, or its key can be verified and placed in the system-wide `known_hosts` file. This behavior occurs with the device's OpenSSH client when `StrictHostKeyChecking yes` is in effect for that host.